**Design note: prompt caching in a TypeScript service and its agent component**

*Context.* Our service calls the Messages API on the Claude API through the TypeScript SDK, and a new component will use Managed Agents. This note records how prompt caching, the reuse of processed prompt prefixes, applies to each part.

*Messages API client.* Calls go through `client.messages`. Older examples use a beta prefix, which we will not copy:

```typescript
// Outdated
client.beta.promptCaching.messages.create(/* ... */);

// Use this
client.messages.create(/* ... */);
```

If anyone sees `TypeError: Cannot read properties of undefined (reading 'messages')`, the usual explanation is an SDK upgrade or a stale example that still has the first form.

*Managed Agents component.* Prompt caching is in beta for Managed Agents on the Claude API. It is always on, so the component needs no opt-in step. The default lifetime of a cache entry is 5 minutes. To observe caching, we read the session's usage, where both cache writes and cache reads appear.

*What the cache holds.* For reference, prompt caching is eligible for zero data retention (ZDR), subject to restrictions for Covered Models, and it is also eligible for HIPAA readiness. The applicable endpoint is `/v1/messages`. With ZDR, the prompts we send and the outputs Claude returns are not stored. The cached material consists of KV (key-value) cache representations and cryptographic hashes, which live in memory for the cache's time to live (TTL) and are deleted promptly after it expires.